Picsart Media Studio, a plugin that creates, edits, and renders videos in Claude, can reframe videos. Under "Reframe Videos," its marketplace listing offers the example prompt "Reframe this video to 9:16, following the speaker instead of center-cropping." The request names 9:16 as the target format and asks that the framing follow the person who is speaking.